A game studio asks Claude to suggest player handles. Its existing validation regex uses a lookahead to forbid names that begin with a digit and a backreference to catch repeated characters. The developer wants to paste it into the schema for Claude's reply.

The `pattern` keyword in Claude structured outputs can't take that regex as written. It doesn't support:

- Backreferences to groups, such as `\1` and `\2`
- Lookahead or lookbehind assertions, such as `(?=...)` and `(?!...)`
- Word boundaries, `\b` and `\B`
- Complex `{n,m}` quantifiers with large ranges

Complex patterns might result in 400 errors, and simple ones work well. The first-character rule can be rewritten with a character class:

```json
{ "type": "string", "pattern": "^[A-Za-z]\\w*$" }
```

The repeated-character check can stay in the studio's own code and run after the reply arrives.